On a non-streaming request, `timeout` in the Anthropic TypeScript SDK bounds everything that an attempt waits for. The Claude API holds back the response headers until the response is complete, so the full time that Claude spends producing the reply counts against the limit. Reading the response body counts against it too. With the setting below, each attempt has one minute for both.

```typescript
const client = new Anthropic({ timeout: 60 * 1000 });
```